`GET /v1/models` and `GET /v1/models/{model_id}`, the list and lookup endpoints of the Claude Models API, gained a new entry on October 6, 2026: `capabilities.server_tools`. For each model, it reported acceptance of two tools, the web search tool and the code execution tool. The code execution answer was found at `capabilities.server_tools.code_execution`.

```
GET /v1/models
GET /v1/models/{model_id}
```